`references/calendar.md`, in the rest-api skill of the partner-built Zoom plugin in anthropics/knowledge-work-plugins, states its own role: it is for endpoint discovery and inventory of the Zoom Calendar API. The file separates itself from the skill's `examples/` directory (written there as `../examples/`). That directory is to be used for orchestration patterns and, the file says, "not as the canonical source of path names."